A learner who wants to study Claude as it is accessed through Google Cloud's Vertex AI, and who wonders which model the lessons assume, will find that it is Claude Haiku 4.5. The questions in the quiz on Claude's features should be answered with that same model in mind. The Claude Academy course that is built this way is called "Claude on Google Cloud".